**Default scopes to allow when app access to Google data is restricted**

By default, Claude Desktop asks for four scopes during in-app Google sign-in (version 19.28495.1 or later) to Claude Models on Google Cloud (Anthropic managed): `openid`, `email`, `profile`, and `https://www.googleapis.com/auth/claude.api`. In an organization that limits which apps may access Google data, the Google administrator has to allow the OAuth client, picking **Specific Google data** with those scopes. That approval is made in the Google Admin console under **Security > Access and data control > API controls**.